**Sending a role to Claude in a Bedrock request**

To give Claude a role in a conversation on Amazon Bedrock, write the role as a string and send it with the request rather than inside the user's message. This role text is called a system prompt. The `converse` function accepts it through a top-level parameter named `system`. The Python call below assumes that `system_prompt` holds the role text, `model_id` the model identifier and `messages` the conversation:

```python
response = client.converse(modelId=model_id, messages=messages, system=[{"text": system_prompt}])
```